**My understanding is that Tseha only describes components as they are now and has nothing on what changed between versions. Correct?**

That's mistaken. Tseha, the Claude marketplace listing that delivers an organization's development standards to Claude, also provides what it calls component updates. These consist of two things: breaking changes between package versions, and migration guidance between package versions. So in addition to the component list and the per-component specs, Tseha carries information about what breaks from one package version to another and how to migrate. Its tool list includes one named `get_component_updates`, alongside `get_component` and `list_packages`.